**Keeping the raw input for debugging**

Debugging a failed Claude tool call is easier when the exact text that broke the parser survives. An application using fine-grained tool streaming can preserve that text and make the failure unambiguous to Claude in one move, by placing the raw string under a single key of a JSON object. A `tool_result` block does not demand JSON content, so the wrapper is chosen for those benefits. Apart from strict tool calls whose blocks stay open, which are omitted from the next request, the raw string goes under the key `INVALID_JSON`:

```json
{"INVALID_JSON": "<the unparseable input you received>"}
```